**`isolatePeerMachines` before Claude Code v2.1.361**

`isolatePeerMachines`, when `true`, makes Claude Code request your approval before Claude's `SendMessage` reaches one of your sessions beyond this machine. Before v2.1.361, a `true` in the project file `.claude/settings.json` applied over any `false`. From v2.1.361, that project `true` gives way to a `false` set by the `--settings` flag, an untracked `.claude/settings.local.json`, or managed settings other than the user-writable Windows HKCU registry.